Load testing a Claude apps gateway deployment without sending requests upstream was made possible by Claude Code 2.1.283. Requests still get built and signed, while each client receives a canned reply. This behavior is opt-in and is configured through a block named `load_test_mode`. For reaching Amazon Bedrock's Mantle endpoint from the gateway, the release supplied a new upstream provider, which is called `mantle`.